For a product in which Claude works through a chain of tool calls, short updates between those calls are the thinking-display option that matches the interface. The Claude API can stream such updates, known as progress notes, through the `display` field of the thinking configuration. A developer building an agent UI needs to check the chosen model first, because these notes come only from some models.